# Zoom Scribe: fast mode and batch mode compared

Zoom's Scribe API transcribes files in two processing modes. The comparison below follows the Scribe skill in the partner-built Zoom plugin for Claude, kept in the anthropics/knowledge-work-plugins repository.

| | Fast mode | Batch mode |
|---|---|---|
| Transport | `POST /transcribe` | `POST /jobs`, then status or webhook |
| Result timing | Immediate synchronous JSON | Asynchronous |
| Best for | One short file, interactive UX | Archives, long media, many files |
| Required fields | `file`, `config` | `input`, `output`, `config` |

**What a fast-mode request carries.** The request must include the `file` to transcribe and a `config`. The skill lists seven common config options: `language`, `word_time_offsets`, `channel_separation`, `timestamps`, `output_format`, `profanity_filter` and `diarization`. The result comes back in the response to the same call.

**What a batch-mode request carries.** In place of `file`, a job requires `input` and `output`, along with `config`. There are three input modes: `SINGLE`, `PREFIX` and `MANIFEST`. The skill notes that the storage provider currently surfaced in the OpenAPI is `S3`.

**How results arrive.** A batch job finishes after the `POST /jobs` call, so the caller either checks the job's status or receives a webhook. The webhook callback is optional and is configured with two fields together, `notifications.webhook_url` and `notifications.secret`.

Only `config` is required by both modes. The remaining required fields differ, so a fast-mode request has two required fields and a batch-mode request has three.